**My collector query for `event.name = "claude_code.hook_registered"` returns nothing, though Claude Code logs are arriving. Also, which fields tell me who and where a record came from?**

The prefix is the problem. In the OpenTelemetry log events that Claude Code sends to your collector, the record's body holds the full name, such as `claude_code.hook_registered`. The `event.name` attribute holds the same name without `claude_code.`, so match on `hook_registered`.

For identity, each record has `session.id`, `process.owner`, and `enduser.id`, although `enduser.id` is absent when **End-user attribution** is off. The record's resource has the Claude Code version as `service.version` and the computer's name as `host.name`. To get the name, set `OTEL_RESOURCE_INCLUDE_HOST` to `"1"` under `env` in the Enterprise Admin Console's Claude Code JSON. Versions before 2.1.336 leave out `host.name`.